An IT director at a hotel group paired one Slack workspace with the company's Claude organization. Staff whose home is another workspace in the same Enterprise Grid keep getting setup instructions when they message Claude directly, and he has been telling them to ask in a channel instead.

Claude Tag can be paired with the entire Grid, which fixes those DMs. On Enterprise Grid, one-to-one direct messages follow each user's home workspace, so a pairing that covers one workspace leaves out people homed elsewhere. A Grid Org Owner or Org Admin sends this in Slack:

```
@Claude connect
```

Claude's reply to someone in that role carries two codes. One begins with `workspace_` and the other with `enterprise_`. In the pairing step, redeem the code that begins with `enterprise_`, which is the Grid-wide one, and leave the `workspace_` code unused.